Aisha maintains the developer tooling at a logistics company. Her agent configuration has grown into a long list of separate MCP servers, one for chat, one for tickets, one for docs, and she would like fewer pieces to look after. An MCP server is a connection through which an agent receives outside context. Unblocked, listed as a plugin on the Claude marketplace, claims: "One MCP server replaces a dozen." Its explanation concerns where the work happens. Context is ranked, compressed and assembled server-side before it reaches the agent, and so, Unblocked says, the agent reasons over higher-quality input. For Aisha, the described setup is a single Unblocked server that does those three steps and then hands the prepared context to her agent.